`bridge-analysis` is a component of the Allium blockchain data plugin for Claude. The marketplace listing calls it a methodology playbook for analyzing cross-chain bridge and messaging-protocol data on Allium. Its stated coverage is CCTP, LayerZero, Wormhole, Across, canonical/application bridges and general lock-and-mint flows. It is one of two methodology playbooks in the listing, the other being `dex-analysis`.